**Q: If the litigation-legal plugin treats a demand letter as immaterial, the files get discarded, right?**

A: No, they are kept. In the Litigation Counsel plugin (`litigation-legal`) from Anthropic's claude-for-legal repository, an immaterial demand stays in the `demand-letters/` folder and only there. It still counts as a work-product record. What it lacks is portfolio tracking, so it has no row in the matter log, `matters/_log.yaml`.

Small-dollar payment demands and routine collections are the plugin's examples of letters that don't need a log row. Materiality is assessed by the `demand-draft` command after the letter is drafted.